# Code review: an error policy for a platform offering Enterprise Frontier Safeguards

The change under review adds a Python table to our own service. It maps Claude Platform failures to actions for workspaces used with Enterprise Frontier Safeguards (EFS), which we offer to our customers.

```python
POLICY = {
    "storage_not_ready": "fail permanently",
    "grant_required": "retry without the user profile ID",
    "storage_not_approved": "record the profile as unapproved",
    "read message 404": "retry until it succeeds",
}
```

**`storage_not_ready`.** Failing permanently is too strict. Messages API requests can return this 503 after a workspace gets a bucket, and the fix is another attempt in a minute. Please also verify the setup before real traffic starts.

**`grant_required`.** This entry blocks the merge. The error can come back when we register a customer's bucket with their user profile ID, and we must not retry with the ID dropped. Route it to our Anthropic account team.

**`storage_not_approved`.** The entry is incomplete. In a workspace with EFS on, a 400 approval refusal can also carry `human_review_exemption_not_approved` or `access_transparency_not_approved` in `error.details.error_code`, and the latter can come from the workspace without EFS too. The action is also wrong: these errors shouldn't be used to find unapproved profiles, since some of their requests might never be refused. EFS still covers those requests, and the workspace's bucket holds their safety data.

**Message 404.** This loop can run forever. An access token can't read a message in the organization that carries our customers' traffic. Neither a key nor an access token can read one from a workspace that is, or once was, linked to a user profile. Retries fix neither case.